**Worked example: pulling a plugin out of directory review**

Priya keeps several Claude plugins in one GitHub repository and is listing them in Anthropic's directory, from which people add plugins on claude.ai. The developer portal at claude.ai/directory/manage treats each plugin folder as its own submission, so she submits six folders in one morning. That afternoon she realizes that one of them, a release-notes helper, needs weeks of rework. It is in review and has never been published, and she doesn't want it to go further for now.

**Step 1: open the submission.** A submission can be taken back at any stage from its own page, so Priya opens the helper from **Submissions**. The portal shows one of three controls according to progress: **Delete draft** for an unsubmitted draft, **Withdraw submission** for something in review that was never published, and **Delist plugin** for a live plugin. Hers is the second case.

**Step 2: withdraw.** She selects **Withdraw submission** in the page header. The **Settings** tab has the same control. The helper disappears from her list, the directory stops scanning and reviewing it, and nothing is published.

**Step 3: count the day's submissions.** Priya has more folders ready, and the limit is 10 submissions per 24 hours. Five remain on her list, but the withdrawn helper still counts, so she has used six of the ten.

**Step 4: come back later.** Once the rework is finished, she selects **Submit new**, chooses **Plugin bundle**, and gives the same repository and the same path as before. Because both match, the portal reopens the submission she withdrew.